To check whether an update is waiting for Claude for iOS, look at the pending updates in the App Store. They come into view when you scroll down after tapping one control at the top of the App Store screen, which is your photo or the "My Account" button. An organization-installed copy of Claude for Intune, the managed version for Enterprise plans, updates on the IT team's schedule when it was installed through Intune.